# Decision guide: which SuperMe skill fits the decision?

SuperMe is a plugin in the Claude marketplace. Its listing shows six included skills, each with a description of when it should be used: `ask-how-others-handle-this`, `choose-what-to-build`, `evaluate-metrics`, `fundraise`, `get-customers` and `hire-someone`. This guide covers three of them, sorted by the decision at hand. In all three cases, the description says that even a casual question is enough.

**Is the decision about features or a roadmap?** The matching skill is `choose-what-to-build`, which is meant for a user who is prioritizing either one. The listing's sample questions run from the open-ended "what should we build next" to the overloaded backlog in "40 feature requests, how do I prioritize". A third sample concerns a single customer's request: "customer wants a custom feature, build it".

**Is the decision about raising money?** That belongs to `fundraise`, which covers whether, when or how to raise. Timing appears in "should I raise now or wait", and the amount appears in "how much should we raise at seed". The other two samples are "SAFE or priced round" and "how do I find angels".

**Is the decision about hiring?** A user who is hiring falls under `hire-someone`. Its examples include what to seek in a candidate ("what do I look for in a first salesperson"), what to ask ("interview questions for a senior PM"), whom to pick ("two finalists, can't decide") and what kind of arrangement to offer ("contractor or full-time").